**The copy editor in Clinical Trial Forecast**

Clinical Trial Forecast is a skill in Anthropic's anthropics/life-sciences GitHub repository that estimates the probability that a registered clinical trial meets its goal and returns a cited report. One of its prompts, `clinical-trial-forecast/prompts/copyedit_section.md`, casts Claude as the copy editor for a single part of that report. The aim is a rewrite that a specialist can read in ten minutes while trusting every number.

The file is a template. Placeholders such as `{{report_kind}}`, `{{indication}}`, `{{asset}}`, `{{audience}}`, `{{title}}` and `{{section}}` are filled in, and its opening line gives priority to the text inserted at `{{style_guide}}`: "READ FIRST — the style guide below overrides any conflicting instruction in this prompt."

The editor works with no tools and may not add facts. Every number, trial name, NCT id, dose, timepoint, table and citation in the input has to survive, along with each figure reference and its italic caption. Nothing substantive may be removed, and no value or parameter name may change. Repetition, hedging, throat-clearing and meta-commentary may be cut, and reshaping the prose is required.

Vocabulary is pitched at a reader with a background in pharma development or biostatistics modelling. Trade terms such as estimand, co-primary, alpha allocation, non-responder imputation, winner's curse and conditional power should be used and need no explanation. The private vocabulary of the simulation model behind the forecast is a different matter and may not appear. That covers parameter ids, symbols (θ, K, W, R) and labels the model gave to a component or a scenario. In their place the editor says what the thing is and, for a scenario, what it assumes.